The enrollments response of the Admin API for Claude Academy puts records in `data`, next to a `next_page` field. An empty `data` signals that no enrollments count toward the organization. Each record, one member in one course, looks like this:

```json
{
  "type": "academy_enrollment",
  "id": "acen_01HXYZABCDEFGH",
  "actor": {
    "type": "user_actor",
    "user_id": "user_01J3K4L5M6N7P8",
    "email_address": "sam@example.com"
  },
  "course_id": "acco_tk9do23ky8ac",
  "course_title": "Claude Code 101",
  "status": {
    "type": "completed",
    "completed_at": "2026-10-08T18:04:00Z"
  },
  "created_at": "2026-10-03T16:20:00Z",
  "updated_at": "2026-10-08T18:04:10.250000Z",
  "badge_issued_at": "2026-10-08T18:04:10Z"
}
```

Only Claude Enterprise organizations without HIPAA readiness enabled can request it.